What goes wrong in a Claude API workload determines what its limit should count. If a person is sitting in front of the application waiting for a result, the thing to bound is seconds. If the danger is an agent going around its loop without finishing, the thing to bound is calls. Where the trouble is overlong replies, the right choice is a token limit.